**I assumed Cowork plugins launched with a private company marketplace, so a whole organization could share them from day one. Was that so?**

It was not. When Anthropic announced plugin support for Cowork, plugins were saved locally to the user's machine. The company described better support for org-wide sharing and management as something coming "in the weeks ahead," and it named private plugin marketplaces as an example of that planned support. At launch, the components of a plugin (skills, connectors, slash commands, and sub-agents) were file-based, which Anthropic said made plugins easy to build, edit, and share.